**Q: Before I turn on `mcp-client-2026-09-15`, is there anything in my response parsing that could break? I currently grab the first content block.**

That habit needs a fix. With this beta, a Claude API response for which the API fetched an MCP server's tool list opens with `mcp_tool_listing` blocks, one per server fetched. Two servers fetched means two such blocks ahead of everything else, so `content[0]` is a listing in those responses.

Skip them by type rather than by position. In Python, with `content` as the response's list of blocks parsed from JSON:

```python
rest = [b for b in content if b["type"] != "mcp_tool_listing"]
```

Use the filtered list only for reading. The assistant message you send back on later requests should keep those blocks.